# How to check your permissions before setting up CMEK on Claude Platform on AWS

Setting up a customer-managed encryption key (CMEK) on Claude Platform on AWS depends on a Claude Console role and on AWS permissions. Verify both before creating the AWS KMS key.

**1. Confirm the organization and your role.** CMEK must already be turned on for your organization, and you must hold the **Admin** role in the Claude Console.

**2. Confirm that you can build the key.** In the AWS account that hosts your organization, you need `kms:CreateKey` to create the key and `kms:PutKeyPolicy` to set its policy.

**3. Review the IAM principal that you sign in with.** Each task maps to specific actions:

| Task | Permissions |
| --- | --- |
| Sign in | `aws-external-anthropic:AssumeConsole` |
| Add a key | `aws-external-anthropic:RegisterKey` |
| View keys | `aws-external-anthropic:ListKeys` and `aws-external-anthropic:GetKey` |
| Attach a key | `aws-external-anthropic:UpdateWorkspace` or `aws-external-anthropic:CreateWorkspace`, plus `kms:DescribeKey`, `kms:Encrypt`, and `kms:Decrypt` on the key |
| Pick the key from a list (optional) | `kms:ListKeys` and `kms:DescribeKey` |

**4. Look closely at the attach row.** It combines two namespaces. One of the two workspace actions is enough, but all three `kms:` actions on the key are required alongside it. A principal that holds only `aws-external-anthropic:` actions does not meet the attach requirement.

**5. Decide on the list picker.** Choosing the key from a list is a convenience, so `kms:ListKeys` can be left out if you don't want it. Note that `aws-external-anthropic:ListKeys` is a separate action from `kms:ListKeys`: the first is part of viewing keys, and the second belongs to the optional picker.